**Audio retention for dictation in Claude for M365**

Dictation in Claude for M365 streams the user's audio to Anthropic for transcription, and the audio is not retained after transcription. What remains is the resulting text, which sits in the composer, the part of the chat input that holds the prompt. Dictation is offered in the desktop versions of Excel, PowerPoint, Word, and Outlook to organizations that use direct Claude authentication.